Events from the Zoom Contact Center Android SDK can fail to fire because of when a listener was attached or detached. Under "Events Not Firing", the Zoom plugin for Claude explains in its Contact Center Android troubleshooting guide that the listener was either attached after the service launched or removed too early. To resolve it, the guide tells developers to add their listeners before calling `fetchUI`.